Tim Novikoff, founder of Super Teacher, an AI tutoring platform for elementary schools, explained the company's commitment to Anthropic in a customer case study. "With Anthropic's strong reputation for AI safety and focus on delivering real value over hype, we decided to go all-in with them," he said. The team was also impressed by the speed of implementation, and Novikoff noted that "getting started with Claude took us less than a day."